Nobody at a bike-share operator remembers how DNS was configured on the Google Kubernetes Engine (GKE) Standard cluster that will host its repair-dispatch agent. The answer matters, because the `cma-sandboxes` Helm chart, which runs a sandbox per Claude Managed Agents (beta) session, takes a `gke` setting that depends on it. Two checks replace guessing.

First, open the cluster's page in the Google Cloud console and read the **DNS provider** field. Cloud DNS means `gke: {dns: cloudDns}`.

If the provider is kube-dns, find out whether NodeLocal DNSCache is running:

```bash
kubectl -n kube-system get pods
```

Pods named `node-local-dns` in the output show that the cache is on, and the values file then needs `gke: {dns: nodeLocalCache, kubeDnsUpstreamIP: <address>}`. A kube-dns cluster without the cache needs no `gke` setting.